**`output_config` holds both `effort` and `task_budget`**

`output_config` is the Claude API request object in which `effort` and `task_budget` appear as sibling keys. `effort` controls how thoroughly the model reasons about each step, and `task_budget` gives an advisory token total for the whole agentic loop (beta header `task-budgets-2026-03-13`). A Python client that compacts its own history builds it like this:

```python
tokens_spent_so_far = 45000

output_config = {
    "effort": "high",
    "task_budget": {"type": "tokens", "total": 128000, "remaining": 128000 - tokens_spent_so_far},
}
```

Your code maintains `tokens_spent_so_far` as the usage of messages removed by compaction, leaving out anything still being sent.